**What are the ecommerce tools called in Fourthwall's Claude plugin? I keep getting the underscores and hyphens wrong.**

The ecommerce tools on Fourthwall's Claude marketplace listing mix the two characters: the prefix `ecommerce` is followed by an underscore, and the words after it are joined with hyphens. The listed tools include these five:

- `ecommerce_activate-promotion`
- `ecommerce_add-design-region`
- `ecommerce_add-draft-colors`
- `ecommerce_add-draft-sizes`
- `ecommerce_apply-draft-to-product`

That pattern differs from other Fourthwall tools such as `checkout_session_add_product`, which uses underscores throughout. Fourthwall is the plugin for making and selling custom apparel, merch and streetwear inside Claude, and its listing mentions managing promotions among the things a seller can do in the chat.